The prefix check tests whether `system`, `tools`, or an earlier message has changed ahead of a thinking block. Giving the beta advisor tool a different `model` is an edit to `tools`. On a Claude Fable 5.2 or Claude Mythos 5.2 executor, sending earlier thinking blocks back after that edit returns a 400 error, so switch advisors in new conversations. Otherwise, send the `thinking-binding-controls-2026-08-01` beta header with this setting, a stopgap that can raise output tokens:

```json
{"thinking": {"type": "adaptive", "block_binding": {"prefix_mismatch_behavior": "drop_block"}}}
```